**How do I dump the database that lives inside my Compose stack?**

*I'm about to upgrade self-hosted Claude Managed Agents. Sandboxes are stopped and everything else is still up.*

That is the right state, because the backup needs the database running. From the old Compose directory, run `pg_dump` inside the `postgres` service and encrypt the output with your public backup key, `cma-backup.agepub`:

```bash
set -o pipefail
docker compose exec -T postgres sh -c 'pg_dump -U "$POSTGRES_USER" -d "$POSTGRES_DB" -Fc' \
  | age -r "$(cat cma-backup.agepub)" -o cma_server-<old-version>.dump.age
```

Make a single substitution: put the old release's number in place of `<old-version>`. Leave `$POSTGRES_USER` and `$POSTGRES_DB` exactly as written. The output file name must be unused, since `age` overwrites existing files.